Deshawn's account briefs describe each target company well, yet he keeps joining first calls unsure who the people on the other side are. He sells cybersecurity training, his team already uses Apollo, and he has been looking up contacts there separately a few minutes before each meeting.

Claude Cowork offers an Apollo connector for account research, the workflow that builds a one-page brief on an account. A connector lets Claude work directly with a tool, and this one pulls firmographics (descriptive data about the company), contacts and recent signals, so the brief opens with who is in the room. Deshawn adds it the way he adds Salesforce or Google Drive, with one connector for each tool he wants Claude to use, and he controls permissions and access. Apollo is optional, so a colleague without it can still produce a brief.